**Decision guide: one workflow run, or several?**

Suppose you want a Claude Managed Agents session to summarize 2,400 support tickets, with one agent per ticket. With dynamic workflows (beta, header `managed-agents-2026-04-01`), the agent writes a workflow, a program that runs many agents in session threads, and each execution is a workflow run. Four rules decide how the job can be split.

**Count the agents first.** One workflow may start at most 1,000 agents over its run's whole life. A request beyond that starts no agent and ends the run with `thread_limit_error`. The ticket job therefore needs at least three runs, or several tickets per agent. The cap is on agents, not threads: the server can rerun a failed agent on a new thread, so a run might show more than 1,000 threads.

**Don't split merely because the job exceeds 64.** That figure is how many threads work at once in a run. At 64, the run waits for one to finish before it creates another. The API doesn't guarantee the number. The session's child-thread limit doesn't apply to a run's threads.

**If you split, stay within the open-run limit.** By default a session holds 10 open runs, and idle ones count. The server refuses an eleventh: the agent's tool call gets an error, and your client receives `workflow_run.error` with `error.type` set to `max_workflow_runs_error`. Over a session's life the number of runs is unlimited, so later runs can start as earlier ones end.

**Rule out a tree of runs.** A parent run that launches child runs isn't possible. Starting a run is reserved for the agent on the session's primary thread, and an agent inside a run's thread can't do it.